# Comparison: Salesforce in Claude, Claude Duet and Home Screen Widgets

Three offerings described on Anthropic's Claude Resources page take three different forms: a plugin, an app, and custom widgets for phones and tablets.

| | Salesforce in Claude | Claude Duet | Widgets |
|---|---|---|---|
| Form | Plugin | App | Custom Home Screen widgets that Claude builds |
| Intended users | Sellers | Busy professionals | Users with an iPhone, iPad, or Android device |
| What it does | Supports company research, call preparation, pipeline review and drafting of CRM updates | Has Claude come to the user first, as a proactive agent for work | Lets a user ask Claude to build a widget |

**Salesforce in Claude.** Anthropic announced this plugin under the title "Bringing Salesforce into Claude." With it, sellers can research companies, prep for calls, review pipeline, and draft updates for the CRM (customer relationship management) system.

**Claude Duet.** Anthropic describes Duet as "an app for busy professionals where Claude comes to you first as a proactive agent." Its defining trait is that Claude makes the first move.

**Widgets.** A widget starts from the user's request: the user asks Claude to build one for an iPhone, iPad, or Android Home Screen. Two conditions apply. Widgets are in beta on the Pro, Max, and Ultra plans, and the Claude app has to be updated to get started.